# Case study: counting issuers and rules at a logistics company

A logistics company calls the Claude API from three places: GitHub Actions, a staging EKS cluster, and a production Kubernetes cluster in its own data center with no route from the public internet. Two teams, routing and support, run workloads in production. The company adopts Workload Identity Federation, in which each workload exchanges a JWT from its identity provider for a short-lived Anthropic token.

**Three issuers.** Registering a federation issuer tells Anthropic that JWTs signed by that provider may assert workload identity for the organization, and the typical layout is one issuer per environment. For each one, an engineer copies the `iss` claim from a real JWT, because the issuer URL has to be that exact value. GitHub Actions yields `https://token.actions.githubusercontent.com`.

**One special case.** The production cluster's `iss` value contains an internal hostname, and Anthropic cannot reach the cluster to fetch its public keys. The engineer sets that issuer's JWKS source to `inline` and uploads the key set. The internal hostname is acceptable because in `inline` mode, as in `explicit_url` mode, Anthropic treats `issuer_url` as a string to compare.

**Four rules.** A second team does not call for a second production issuer. One issuer can hold many federation rules, split by team, namespace, or permission level. Each rule says that a JWT from issuer X with claims like Y gets a token for service account Z with scope S. Production receives two rules, while staging and GitHub Actions receive one each.

**The inventory sheet.** ID prefixes keep the entries apart:

| Prefix | Resource | Count |
|---|---|---|
| `fdis_...` | Federation issuer | 3 |
| `fdrl_...` | Federation rule | 4 |
| `svac_...` | Service account | 4, one per rule by the company's choice |